A Connector Request Block in the Claude API's beta Connectors API has no ID of its own. The block, which stops an organization's members from asking for one directory connector, is addressed by `directory_connector.id`, the ID of the blocked connector's listing in the connector directory. That value is what goes in the path of `GET /v1/organizations/connector_request_blocks/{directory_connector_id}`. The API serves Claude Enterprise organizations only, and not Claude Platform (Claude Console) organizations or organizations with HIPAA readiness enabled.